**Q: The RFQ gives two different delivery dates, and we only captured one quantity though they wanted several price tiers. What does claude-for-manufacturing do with that?**

Both cases let the quote proceed with a stated caveat, according to the plugin's intake form contract. Contradictory values go in `ambiguous_register`. When it has an entry on a field the quote depends on, the `quote-build` skill quotes against one value, names which one, and states the other explicitly.

Quantity breaks are multiple entries under `quantities`, as in the contract's worked example:

```yaml
quantities:
  - { qty: 250, uom: each }
  - { qty: 1000, uom: each }
```

If only one entry is present although breaks were requested, `quote-build` quotes what is there and states that breaks were not captured.